**How to use the self-hosted runner options added in Claude Code 2.1.328**

The self-hosted runner in Claude Code has an orchestrator, started with `claude self-hosted-runner orchestrator`, and hooks named `checkout`, `post-session` and `spawn-runner`. These steps use the options as version 2.1.328 shipped them.

1. **Name a repository's folder.** At `--capacity 1`, pass `--repository-folder` to name the folder that sessions use for a repository, in place of its path under the base folder, which can't be a symbolic link. Runners at `--capacity 1` also began refusing a session earlier when the path of a repository it pushes to is a symbolic link.

2. **Label a session.** Add `--metadata key=value` to `claude --environment` to label the session for the `spawn-runner` hook.

3. **Choose which labels reach the hook.** Give `--hook-label` to `claude self-hosted-runner orchestrator`, which hands the chosen session labels to `spawn-runner`.

4. **Read the session identifier.** Both `CLAUDE_RUNNER_SESSION_UUID` and `CLAUDE_CODE_REMOTE_SESSION_UUID` are set for the session and for its `checkout`, `post-session` and `spawn-runner` hooks.

5. **Decide on the built-in `gh api`.** Where settings guard Claude's GitHub tools by name, it is off by default. This option turns it on:

```
--use-anthropic-gh true
```

6. **Watch the two new metrics.** On the orchestrator's `/metrics`, `claude_code_self_hosted_orchestrator_session_queue_wait_by_reason_seconds` lets you tell a re-opened session's wait from a new one's. The metric `claude_code_self_hosted_orchestrator_sessions_given_up_total` counts, by cause, how often Anthropic gave up starting a runner for a session.